A content editor for a travel company wants to compare which articles bring readers in. Her report mixes pages from two domains, includes traffic from the company's app, and seems to count the same reader viewing a page several times. She suspects the comparison is unfair. In GA4 Skills by Automations.app, a Claude marketplace plugin for Google Analytics 4 (GA4), the ga4-landing-view-grain skill is meant for this kind of report. Automations.app describes it as auditing GA4 landing pages and page-path/content reports for mismatched scope, repeated views, mixed hosts and web/app stream scope, and building actionable content comparisons. Her two domains are the mixed hosts, her app traffic is a matter of web/app stream scope, and her double-counted readers are repeated views.